The `ce-project-tags-2026-10-09` beta gives access to the project tag endpoints of the Admin API, which Claude Enterprise organizations use to label claude.ai projects with codes such as `CC-4410`. Every request to those endpoints needs this value in the beta header. The Anthropic SDK and the `ant` CLI send it automatically, provided that you run the latest version of whichever tool you choose.